**Q: Zoom Rooms locations, tags, device profiles: which scope for editing them?**

All three fall under the Zoom classic OAuth scope `room:write:admin`, according to the classic scopes reference in the Zoom plugin for Claude (in anthropics/knowledge-work-plugins).

- **Locations:** add or delete a location; update location settings, the location profile and the location structure; change a Zoom Room's location; change the assigned parent location.
- **Device profiles:** create, get, update and delete a device profile.
- **Tags:** create, edit and delete a Zoom Rooms tag; assign tags to a Zoom Room or to rooms by location ID; un-assign tags from a Zoom Room.